Claude Duet (research preview) uses your plan's limits. The work that this proactive agent does in the background counts too, including the morning brief on your email and calendar and the check-ins on your connected apps. As a result, you may reach your limits sooner than you would with chat alone. The help center explains pricing and usage limits.